**Design note: where Conditional Access checks happen for Claude's Microsoft 365 connector**

Conditional Access is Microsoft Entra's policy layer for sign-ins. Its policies apply to the connector for work or school accounts, though not always as they would for someone working directly in Microsoft 365, because the traffic has two phases.

*Phase one is the connection.* The member signs in, and Entra evaluates the organization's policies against that sign-in.

*Phase two is everything afterwards.* Claude's servers make each later request. Anthropic's backend infrastructure keeps the credentials encrypted and manages them (the MCP server itself does neither the storing nor the managing), and Microsoft's Azure SDK handles the per-user On-Behalf-Of token exchange and caching for the Graph API. In Anthropic's testing, Entra sees these requests as arriving from Anthropic's outbound IP addresses. They identify the member and carry the device recorded at connection, not the member's present device or network.

The consequences differ by policy type:

- **Multi-factor authentication (MFA)** is supported and is enforced in phase one. If the existing MFA policy doesn't apply to the connector sign-in, create a separate, condition-free policy requiring MFA for the two Claude applications.
- **Device compliance** is supported with different timing. In testing, the connecting device is the one evaluated. A device that fails the policy passes the connect screen, and its requests fail from the first tool call. Later checks use the record from the member's most recent connection. Excluding the Claude applications from the policy removes the check.
- **Location and network restrictions** are unsupported. Server-side requests always appeared in testing to originate from Anthropic's IP ranges, so limiting sign-ins to a company network or VPN blocks every member. Sign-in frequency policies are affected the same way. Anthropic's IP ranges can be excluded from such policies.